The board of a nonprofit that runs a grant-writing helper wants two recurring summaries of Claude usage: a short one each Friday and a longer one at month's end. The volunteer developer has been summing hourly figures in a spreadsheet to get there.

Daily buckets suit both. On `/v1/organizations/usage_report/messages`, the usage endpoint of the legacy Usage and Cost API, `bucket_width=1d` is the granularity intended for weekly and monthly reports. The default limit of 7 buckets matches the Friday summary. The maximum limit is 31 buckets, which fits even the longest month.

A month exceeds the default, so the developer checks `has_more` and, while it is `true`, sends the `next_page` value as `page`. The nonprofit needs a Claude Console organization and Admin API credentials. The beta Usage and Cost Analytics API is recommended for new integrations.